**Why a twelve-page PDF arrives as text plus twelve images**

Send a twelve-page report in a Claude Messages API request, and the model is handed twelve page images, each accompanied by the text extracted from that page. It works from both forms together. This pairing is the extraction step of PDF support, a feature of every active Claude model, including `claude-opus-5-6`. The developer sends the PDF in a `document` content block, and the system performs the image conversion and text extraction.